**Claude Fable 5.2 starts calling tools without saying anything**

*So here's a funny one. A user types a request, and Claude Fable 5.2 just fires off a tool call with no "here's my plan" first. Then it's sometimes pretty silent for the rest of the run too. Can I change that?*

Yes, through the prompt. Both behaviors are known for Claude Fable 5.2: it might make its first tool call without stating what it is about to do, and it sometimes writes few progress updates across a long run of tool calls.

Address each one directly. Ask for an opening line that says what the model is about to do, and ask for regular updates while the work continues. The Claude Fable 5.2 prompting guide covers this under "Keep users informed during long turns."